Two services share conversations in a home repair advice product: a chat service answers homeowners, and a follow-up service continues the stored conversation later. Most handoffs work, but a few fail on the Claude API with a 400 `invalid_request_error`:

```text
messages.{i}.content.{j}: Input tag 'fallback' found using 'type' does not match any of the expected tags: {tags}
```

This message has a specific meaning: the history holds a `fallback` block, and the request has no `server-side-fallback` beta. Such blocks come from server-side fallback, the beta feature that retries a refused request on another model. The chat service uses it, so some saved histories include the block. The follow-up service sends those histories without the beta.

Make the follow-up service send the beta as well, for example `server-side-fallback-2026-07-01`, and keep it on every request of the conversation.